A former tutor sketching a business plan for software that teaches children automatically is unsure what she actually has to build. Tim Novikoff, founder of the elementary-school AI tutoring platform Super Teacher, divided the job into two parts: "Creating an AI tutor requires two key components: building a platform for automated instruction at scale, and developing educational content for that platform." The first is the software that delivers instruction to many students; the second is the lessons it delivers. Anthropic's case study shows Super Teacher using Claude on both sides. Claude generates initial code for games and interactive components, which engineers review, and it drafts lessons, which experienced teachers then develop.